**One paragraph, four times in a single result**

An internal wiki search tool for a Claude API assistant splits each question into several sub-queries and returns one list of passages per sub-query. Popular passages match several of them, so the same paragraph appears repeatedly within one result and is billed each time.

The fix belongs in the tool's output formatting. Print each passage once, tag it with the queries that returned it, and keep the label the model cites it by, so citations still resolve. An illustrative layout:

```text
[doc-12] (queries: "vpn setup", "remote access")
Install the client, then sign in with your work account.
```

Here `doc-12` is the unchanged citation label, and both matching queries remain visible. The developer should first check how much input the duplicates account for. When repeats are a small share of input tokens, this deduplication can be skipped.